Strict tool use on Claude Platform is enabled by setting `strict: true` on a tool definition, and it makes the inputs that Claude generates for that tool follow the tool's JSON Schema. To enforce the schema, the API compiles each strict tool's `input_schema` into a grammar. That compilation runs through the same grammar pipeline that serves structured outputs, the Claude API feature for getting validated JSON responses.